Building a history table for a tax-season scheduling agent's note cleanups, a developer copies the model field from the reply into a text column and gets a dictionary instead. The token columns all show zero.

Both results match the `dream` resource of Claude Managed Agents Dreams, a research-preview feature that reorganizes a memory store. The request sends the model as a plain string, such as `model="claude-opus-5-6"` in the Python SDK, while the response wraps it in an object. The four `usage` counters are 0 at creation:

```json
{
  "model": { "id": "claude-opus-5-6" },
  "usage": {
    "input_tokens": 0,
    "output_tokens": 0,
    "cache_read_input_tokens": 0,
    "cache_creation_input_tokens": 0
  }
}
```

The table should store the model's `id` and refresh `usage`, which updates while the dream is `running`. The resource also echoes `inputs` and `instructions`, which can fill further columns.